A shift lead at a machine shop sees a grinder named as down on the morning page, although the newest export shows no open stop and no open repair order for it. The grinder had a ninety-minute stop four days ago and has produced nothing since, while the mills kept running.

That pattern is enough for `pulse_compute.py`, the compute engine of the morning-plant-pulse skill in Anthropic's Claude for Manufacturing plugin. Its `down` line, which names machines that are down whatever their records say, also includes a machine with a stop of an hour or more, an older stop with no end, or an open diagnosis in the last 7 days. The condition is that the machine has made nothing since and other machines have. For a machine with no output rows at all, only last night's records count under this rule.